What reads like a complaint may really be a question. Someone who says a package has kept them waiting over two weeks might want to know their order status, and a classifier on a Claude model such as `claude-haiku-5-5` might misclassify the ticket. Showing Claude genuine customer messages of this sort, tagged with the intent behind them, addresses the gap. Where intents are especially nuanced, also describe their differences so the distinction carries over to new tickets. This edge case is called an implicit request.